**Claude Code exits at startup on an SSH host that has no sandbox**

Claude Code reports no sandbox on Windows, so a Claude Desktop SSH remote session that requires one needs a macOS or Linux host. A Linux host can fail in the same way when the error details read `dependencies are missing`. There the administrator checks the host first, then installs the sandbox dependencies, and the user sends a message in the session afterward. In both cases Claude Code exits while starting, and the error is known as "A required sandbox isn't available".